A maintainer of a small mail server believes that an old authentication module is off, because the changelog says so, and wants to know whether strangers can still reach it. A changelog cannot settle that, since "not enabled by default" describes configuration intent and not reachability.

The Claude Security plugin for Claude Code handles this in Stage 1 (Default Attack Surface Reduction) of its attack-surface-analysis skill. That stage tells Claude never to assert reachability from file names, docs or configuration intent. Claude is to trace the actual code path from the entry point to the candidate, meaning code that is reachable by default but unused by default functionality, and to record that path. Ordering facts get the same treatment: before claiming parse-before-check, where input is parsed before the code checks whether that input type is enabled, Claude must confirm the order in the code.